A help desk lead knows his company's automation platform can reach many of their systems, and he wishes his technicians could get at that power by typing a request in a conversation.

For teams on Tines, a workflow orchestration and automation platform for security and IT, Workbench fills that role. Anthropic's case study on Tines describes Workbench as the company's universal AI copilot, driven by Claude Sonnet. It offers all the connectivity and workflow power of Tines in a secure chat environment. The result, in the case study's account, is a conversational interface through which teams access Tines' full automation capabilities. Workbench is one of three places where Tines integrated Claude. The other two are Automatic Transform Mode, which uses Claude Haiku, and Agents, which uses Claude Sonnet.